**Leaving one nightly batch out of your traces**

A team may run a huge nightly Message Batch on the Claude API and have no use for the many `anthropic.messages.create` spans emitted while its requests are processed. The opt-out described on December 10, 2026 works batch by batch, at the moment of creation. On the request that creates the batch, the team includes a header with the sampled flag off. That header is `traceparent`.